A school district's timetable assistant, written in Go, is supposed to run under the role attached to its cloud instance. Instead its Claude calls go out as a developer's personal identity, whose keys were left in the machine's environment.

This follows from how the Claude Platform on AWS client (Anthropic-operated Claude access through AWS) finds credentials. It walks the standard AWS precedence chain in this order:

1. explicit constructor arguments
2. the environment variables `AWS_ACCESS_KEY_ID`, `AWS_SECRET_ACCESS_KEY` and `AWS_SESSION_TOKEN`
3. the shared profile
4. an assumed role or instance metadata

The leftover keys sit at step two, ahead of the role at step four. Once those variables are removed, and no shared profile or constructor credentials are present, the role is what remains for `anthropicaws.NewClient(ctx, anthropicaws.ClientConfig{})` to resolve.